A fallback credit token can't be sent in the same Claude API request as `fallbacks`, the field for the server-side fallback beta. Receiving one is still possible. The headers `server-side-fallback-2026-07-01` and `server-side-fallback-2026-06-01` are also fallback credit betas, so a refusal on a request that uses `fallbacks` has the token fields and can return a token.